An IT volunteer for an animal rescue has been asked whether the staff can look up supporters, fundraisers and donations from inside Claude. Before she recommends anything, she wants an exact inventory of the actions on offer.

The Blackbaud plugin's page in the Claude marketplace gives that inventory. The plugin provides six tools, meaning named operations that it makes available in Claude:

```
get_constituent_details
search_for_constituent_by_name
search_for_event_by_name
get_event_details
get_gift_details
generate_content
```

Going by the names, constituents and events each have a search by name and a details lookup. Gifts have one tool, `get_gift_details`, and the sixth tool is `generate_content`. She can compare the staff's three requests with this list: supporters match the two constituent tools, fundraising events match the two event tools, and donations match the gift tool.